The frontend-design skill in anthropics/claude-plugins-official says AI-generated design "right now" clusters around five traits, three of which are visual looks. One is a warm cream background near #F4F1EA with a high-contrast serif display and a terracotta or warm-clay accent, often near #D97757; the skill notes this is Anthropic's own Claude-interaction accent, so on a user's brief it reads as a tell. Another is a near-black background with a single bright acid-green or vermilion accent. The third is a broadsheet-style layout with hairline rules, zero border-radius and dense newspaper-like columns.